**Q: We'd like to try a second embedding model next to our vector and BM25 indexes. Is the hybrid retriever design stuck at two search methods?**

No, it's modular. In the hybrid RAG (retrieval-augmented generation) pipeline from Claude Academy's "Claude with Amazon Bedrock" course, the Python `Retriever` class works with any index that implements the same interface as `VectorIndex` and `BM25Index`, meaning `add_document()` and `search()`. A different embedding model, a specialized domain search or another retrieval technique can all join the pipeline on that one condition.

The constructor already accepts any number of indexes:

```python
def __init__(self, *indexes):
    self._indexes = list(indexes)
```

Build your new index with those two methods and pass it to the `Retriever` alongside the existing ones.